**Filtering a TRES rollup rule by sub-transaction type**

To narrow a TRES Finance rollup rule to one kind of sub-transaction, the rule's `subtxType` field takes one of 34 allowed values, shown here in alphabetical order:

```
BANK_DEPOSIT, BANK_WITHDRAWAL, BURNED, COMMISSION, DELEGATION,
EXCHANGE_BUY, EXCHANGE_DEPOSIT, EXCHANGE_LOAN, EXCHANGE_SELL,
EXCHANGE_SETTLEMENT, EXCHANGE_TRANSFER, EXCHANGE_WITHDRAWAL, FEE,
FIAT_TRANSFER, FUNDING, GAS, GROUP, INTEREST, MINING_REWARD,
NATIVE_TRANSFER, PAYMENT, PLUG, REBATE, REEVALUATION, REWARD, ROLLUP,
ROLLUP_FEE, TOKEN_TRANSFER, TRACE_TRANSFER, TRANSFER_DELEGATION_REWARD,
UNDELEGATION, UNVEST, VALIDATOR_CREATION, VEST
```

For gas and fee rollups, the tres-rollup-rules skill for Claude Code leaves `subtxType` unset and uses `fees: ONLY`. The values belong to the enum named FinancialAction.